**Personal GitHub Enterprise connections don't carry into Claude Tag channels**

*Q: Claude works on our Enterprise Server repo fine in my DM. In the team channel it can't get to the same repo, even though I'm the one asking and my account is connected. Why the difference?*

A person's own GitHub Enterprise connection doesn't apply in channels. There, Claude Tag uses the repositories granted through bundles, for GitHub Enterprise Server just as for github.com. Your one-to-one direct message works because it goes through your own account. For the channel, the repository has to be granted in a bundle that applies to that channel. In the dialog for adding a repository to a bundle, select the registered host in the **GitHub instance** picker and grant the repository.